**What's the practical difference between a thread going idle and a thread being terminated in Claude Managed Agents? Can a terminated one pick up more work?**

It can't. In Claude Managed Agents (beta), `session.thread_status_terminated` reports that a session thread has ended and accepts no further input. `session.thread_status_idle` only says that the agent is awaiting input.

Termination has several possible causes. The thread may have been archived, or it may have encountered an unrecoverable error. An advisor thread terminates as well once its consultation ends, which is its normal finish. So the event type alone doesn't indicate a failure. Stop targeting the thread once you see it: a `user.interrupt` that names a terminated thread returns a 400 error.